**System design write-up: which sections does the Engineering plugin's documentation skill want?**

That document type is called an architecture doc in the `documentation` skill, which ships in the Engineering plugin of Anthropic's knowledge-work-plugins repository. The skill asks it to cover four areas. Context and goals are listed first. A high-level design follows, and the skill specifies that it comes with diagrams. Key decisions and trade-offs make up the third area, and the fourth is data flow and integration points. Architecture docs are also named in the skill's description as a kind of technical writing it helps with.